An application built on Claude Opus 5.6 or on any Claude Fable or Claude Mythos model won't find its model on one Foundry option's list for compaction with preserved thinking, the beta for keeping thinking valid after an API-written summary. That option names only Claude Haiku 5.5, Claude Sonnet 5.5, Claude Sonnet 5.6, and Claude Opus 5.5, and it is Microsoft Foundry (hosted on Azure).